**Q: What files does asset-comps synthesis read and write, and what's the bullet check about?**

In anthropics/life-sciences, the asset-comps synthesis phase reads `waypoints/enumeration.json` and `waypoints/findings.json`, then writes `<workdir>/waypoints/competitive_map.md`. Claude next searches that file for lines starting with a list marker: `-`, `*` or a number and a dot, each followed by a space. Lines starting with `**`, such as "As of", aren't bullets. Any bullet outside "Other programs", Gaps and Sources is rewritten as sentences or a table row, and the search repeats until none are left. The instructions warn against skipping this step because "first drafts usually have some".